**Briefing: the Cherny and Sumner live coding session at Code w/ Claude 2026**

Code w/ Claude 2026 included a session titled "Live coding session with Boris Cherny and Jarred Sumner." Its listing on claude.com opens with a question: "Ever wonder how the Claude Code team uses Claude Code themselves?" The session answered by demonstration, with two people livestreaming their everyday workflows together.

**Participants.** Boris Cherny appeared as Head of Claude Code. Jarred Sumner appeared as the creator of Bun.

**Format.** This was a live coding session delivered as a livestream. Cherny and Sumner presented jointly, and the material was the way they work from day to day.

**Subject.** Claude Code was both the tool on display and the product of the team whose habits were being shown. The stated purpose was to let viewers see how that team uses Claude Code in its own work.

**Availability.** A recording exists, and the session's page offers it under the label "Watch recording." The page is at https://claude.com/code-with-claude/session/sf-live-coding-session-with-boris-cherny-and-jarred-sumner.